`BetaRBACGroup` is the object returned by the Claude API's Update RBAC Group endpoint, `POST /v1/organizations/rbac_groups/{rbac_group_id}`. It represents the RBAC Group that the request addressed. The endpoint belongs to the beta organization API, is limited to Claude Enterprise organizations, and changes the name of a group unless that group's source type is `"scim"`.